Something is off with a server that Ravi uses in Claude Desktop, and he wants to examine it exactly as configured there. He is wary of two things: cluttering his MCP Inspector server list with entries he needs only today, and having a tool rewrite Claude Desktop's settings. His workaround has been to make a scratch copy of the file first.

The copy is unnecessary. The MCP Inspector can launch read-only against another client's config with the `--config` flag:

```bash
mcp-inspector --config ~/Library/Application\ Support/Claude/claude_desktop_config.json
```

`--config` guarantees that the file is served as-is and is never written, seeded or migrated. It also leaves the catalog, the Inspector's writable server list, untouched. That is the difference from importing through **Add Servers**, which merges the imported servers into the active catalog.